**Q: Our bootstrap endpoint is sluggish some mornings, and people open Claude for Excel to find none of the company skills. I assumed the add-in would just wait. Is there a timeout?**

Yes, 10 seconds. In Claude for M365 deployed through Bedrock, Vertex AI, Foundry, or an LLM gateway, each bootstrap call has 10 seconds in total. That budget covers getting the user's Microsoft Entra token, when the add-in uses one, and receiving your endpoint's response.

When the add-in loads with an existing connection and the call runs past 10 seconds, it has no admin-provisioned skills until a later bootstrap call succeeds, which matches what your users see.

One call is exempt from the limit: the call made when the add-in sets up a new connection, for example at first use or after a sign-out.